A library-cataloguing agent on `claude-haiku-5-5` sometimes quits just after asking a stronger model for help, with no advice received. Its loop continues only while there are client tools to run.

With the beta advisor tool (Messages API, header `advisor-tool-2026-03-01`), a response can stop at `pause_turn` while the server-side advisor call is pending. The Python loop needs three branches:

```python
MAX_TURNS = 10
for turn in range(1, MAX_TURNS + 1):
    response = client.beta.messages.create(
        model="claude-haiku-5-5",
        max_tokens=4096,
        betas=["advisor-tool-2026-03-01"],
        tools=tools,
        messages=messages,
    )
    messages.append({"role": "assistant", "content": response.content})
    if response.stop_reason == "pause_turn":
        continue
    if response.stop_reason != "tool_use":
        break
    results = run_your_tools(response.content)
    if results:
        messages.append({"role": "user", "content": results})
```

`pause_turn` re-sends so the API completes the call; the advisor must stay in `tools`, or a 400 `invalid_request_error` follows. `tool_use` runs client tools through `run_your_tools`, the developer's dispatch function returning `tool_result` blocks. Anything else, such as `end_turn` or `max_tokens`, exits, and a `max_tokens` cutoff still needs handling. Requests that enable Resumable Messages (beta) continue a pause with its resumption token.